# Choosing what to ask Claude Tag for on GitHub

From Slack, Claude Tag can answer questions about code, follow pull requests, and return changes as draft pull requests, always within the GitHub repositories an admin granted to the channel. Match the request to your situation.

**You need to know how the code behaves, and its author is away.** Ask the question in the thread. Claude clones the repository, reads the code, and posts the answer. Add "Name the files involved" so that anyone can open those files and verify it.

**You are blocked on a pull request.** Ask Claude to subscribe to it. Claude posts in the thread when the pull request updates, whether a teammate opened it or Claude did. It reads workflow runs and logs, so its post reports whether checks passed or failed. A subscription is standing work, which you can list or cancel later.

**You keep postponing a small, well-understood change.** Docs that drifted from the code, a config key with its old name, and a dependency one version behind all fit. Describe the change and include a definition of done, meaning the condition that counts as finished, so the session can check its own work. The result is a draft pull request linked to the thread.

**A report arrived and nobody knows whether it is a bug.** Ask for either outcome, in the channel where the report landed:

```text
@Claude a user reports that exports drop rows with empty dates. In acme/data-pipeline, is that a bug or intended behavior? If it's a bug, open a draft PR with a fix; if it's intended, explain here what the code does.
```

With this wording, the thread gets an answer even if the behavior is intended.